**`StartRawRecording()` and missing video frames**

`StartRawRecording()` must be called first when no video frames arrive in a Zoom Meeting SDK for Windows application, says the partner-built Zoom plugin's Windows Meeting SDK skill. In the skill's raw video example it is a method of the meeting recording controller. The same troubleshooting table handles failed authentication separately, advising developers to check the JWT token and the error codes.

```cpp
IMeetingRecordingController* recordCtrl = 
    meetingService->GetMeetingRecordingController();
recordCtrl->StartRawRecording();
```